Continuing to use the official registry of Model Context Protocol (MCP) servers after its terms have changed counts as accepting the new version. Anyone who objects to a change should stop accessing and using the service. Changes may be made, for instance, when the law or the protocol itself changes, and they are announced through a notice on the website or its successor. This arrangement is set out under Modification in the Official MCP Registry Terms of Service, effective 2025-09-02, for the Registry now in preview.